A debugging line in a real-estate listing generator printed the service's Entra token into a shared log. The service runs on Azure with a managed identity and trades that token for Claude API access, and the team wants to know how exposed it is and what to switch off.

In Workload Identity Federation, the issuer record's `max_jwt_lifetime_seconds` sets the token lifetime that Anthropic accepts. Managed identities need `86400`, and that carries a tradeoff: the longer the accepted lifetime, the longer a leaked Entra token remains exchangeable for an Anthropic access token.

The response to a leak is to disable the federation rule, which is the resource that matches token claims to a service account. Rule design matters too. A tight match on `oid`, the claim holding the managed identity's object ID, limits which identities can exchange a token.